**Overfitting in scvi-tools**

Overfitting, as the scvi-tools troubleshooting guide in Anthropic's Bio-Research plugin (anthropics/knowledge-work-plugins) describes it, appears as a validation loss that increases. Its stated cause is a model that is too complex or has trained too long. The guide offers three fixes: enable early stopping with a patience of 10, add regularization through dropout, and reduce complexity to a single layer.

```python
# 1. Enable early stopping
model.train(early_stopping=True, early_stopping_patience=10)

# 2. Add regularization
model = scvi.model.SCVI(adata, dropout_rate=0.2)

# 3. Reduce model complexity
model = scvi.model.SCVI(adata, n_layers=1)
```